On Friday afternoon, a developer-relations lead named Tomás is staring at a blank message box. His company is rolling out Claude Code, and he has to tell the engineers about it in chat, write something for the managers who live in email, and then keep the updates coming as the rollout moves along. He was about to draft every message from scratch.

The communications toolkit saves him that effort. It provides ready-to-send templates for Slack, Teams, and email, and it covers every stage of a Claude Code rollout. Tomás opens the toolkit from Claude Academy's "Set up and govern Claude Code" page, under "Plan your rollout," and picks the template that matches the channel and the stage his company has reached.